# Context in a Claude chat

In a Claude chat, *context* means everything Claude reads before it replies. It has three parts: the message the user has just sent, the rest of the conversation, and any files attached to the chat. Claude reads all of it before answering, so an attachment or an earlier turn in the same conversation counts as context just as the latest message does.

Earlier chats are a separate matter. Unless memory is on, a new chat begins with nothing from the user's previous chats. A researcher who described a project in detail on Monday and opens a new chat on Tuesday, with memory off, has to supply that description again.

The Claude Academy course AI Fluency for Scientists (beta) treats giving an AI the right context as a key AI fluency skill. Its reasoning is that AIs such as Claude tend to produce generic answers when they have no context about the user's work.

More context is not always better, though. The general rule is to give Claude the least amount it needs to perform the task well. That rule has a lower and an upper limit:

- **Lower limit:** Claude needs enough information to judge what is relevant to the work.
- **Upper limit:** the information should stop short of biasing the answer.

The course treats locating the point between these limits as a matter of judgment, and as a skill that improves over time.